**Cancel arrives before Claude has answered the latest update**

An application puts a progress update for job 12 into `messages`, and the user cancels before any Claude response follows it. Appending a `failed` result would give the async tool call a second result where only one fits. On the Claude API the application overwrites the update with the `failed` result and carries the update's output over so it isn't lost. Adding without overwriting applies when a response from Claude already follows the call's last result.